How can an application call a frontier Claude model and still pay the cheaper rate on most of its usage? The answer lies in token allocation. If a lower-cost Claude model runs alongside the frontier model and receives most of the tokens, then most of the tokens are charged at the lower price, and only a minority carry the frontier price. Designs that pair the two models for this billing effect are known on Claude Platform as multimodel strategies.